"Sales were strong, results were mixed." A regional manager of a small chain of hardware stores has read summaries like that for years and still can't tell which store needs a visit.

Anthropic's Small Business plugin sets writing rules against this. The report-builder skill applies them to its chat summary, and every reporting skill in the plugin shares them:

- Numbers lead and words follow: "USD 43,200, up 8% versus last year" replaces "sales were strong."
- Every number carries its comparison, since a figure with no baseline is a missed insight.
- The outlier gets named. The skill's example is "Portland is down 22%, the only location below last year," which beats "results were mixed."
- The summary holds three findings at most, and the workbook holds everything else.

Under these rules the manager's summary would point to the lagging store and show how far it fell.